An integration developer was handed a client ID and secret for a protected MCP server, and the authorization server's admin now asks which address to allow for redirects.

Everything he needs is under **OAuth Settings** in that server's Server Settings in the MCP Inspector web client. He enters the client ID and secret, then copies the read-only **Redirect URI** into the pre-registered client. The URI follows the origin he opened the Inspector at and the callback path (default `/oauth/callback`), so changing either changes the URI. **Scopes** are typed space-separated.

The same panel offers **Request refresh token**, **Send scope on token refresh**, **Use DPoP (sender-constrained tokens)** and **Revoke tokens on clear**, along with additional authorization parameters and overrides for the authorization and token URLs. The client secret goes to the Inspector's secret store.